**To avoid cut-off answers I set `max_tokens` to a huge number, assuming the Claude API would just cap it. Now I get a 400. Why?**

A `max_tokens` value above the model's limit is rejected with a 400 `invalid_request_error`, so the request fails validation instead of running. Lower it to a positive integer within the limit of the model you're calling. If the 400 persists and your request includes tools, inspect those next: an invalid schema in a tool definition is another parameter-validation failure that returns the same status. Neither error is retryable, so read the error's message, correct the parameter or the schema, and then send the request again.